**A call's own event is the trigger**

Each tool call's event, such as `agent.custom_tool_use`, is what a client acts on in a Claude Managed Agents (beta) session with async tools, where the agent keeps working while calls run. To see those events, keep a stream open, or list the events of `running` sessions too. Idle events and webhooks aren't dependable signals, since the session stays `running` while other work continues and they might never come. Several idle events can also list the same call, so run each call only once.